**Q: I supervise a clinic and I'm reviewing the California deadline ranges in the legal-clinic plugin. Am I right that the statute and rule citations shouldn't be treated as verified out of the box?**

That's right. In the California plausibility-band file of the legal-clinic plugin (`legal-clinic/references/plausibility-bands/CA.md` in Anthropic's claude-for-legal repository), every citation carries this status by default:

```
[model knowledge — verify]
```

The status applies to each citation in the file, in both the California and the federal tables, unless the supervisor has replaced that citation with a connector-retrieved or user-provided source. A cite such as CCP § 337 for written contracts or FRCP 12(a) for a federal answer therefore still needs verifying until the supervisor has made that replacement.